**An approval dialog that explains itself**

Users of Henrik's desktop file assistant complained about its approval pop-up. It asked them to allow an action but gave little hint of why, or which file was involved. Henrik had started writing a lookup table of friendly labels for each tool.

His app uses the `can_use_tool` permission callback in the Claude Agent SDK for Python. Version 0.1.74 added five fields to `ToolPermissionContext` to enable richer permission prompts in those callbacks: `decision_reason`, `blocked_path`, `title`, `display_name` and `description`.

```python
def dialog_lines(context: ToolPermissionContext):
    return [
        context.title,
        context.display_name,
        context.description,
        context.decision_reason,
        context.blocked_path,
    ]
```

With version 0.1.74 or later installed, Henrik's callback passes its context to this helper and fills the pop-up from the returned values.